**`subscribe()` with a chunk lambda (Anthropic Java SDK)**

`subscribe()` attaches your code to an asynchronous Claude message stream. In its simplest form it takes a lambda, which is handed each chunk of the response as that chunk arrives.

```java
client.async().messages().createStreaming(params).subscribe(chunk -> {
    IO.println(chunk);
});
```

In this call, `client` is an `AnthropicClient` and `params` holds the `MessageCreateParams` of the request. The lambda deals with chunks only. Reacting to an error or to the end of the stream takes one more step: pass an `AsyncStreamResponse.Handler` to `subscribe()`, or chain `onCompleteFuture()` after it.